**Posting a status update on a Linear project**

To tell others how a Linear project is going, send the project's ID, the text of the post and a health value to `projectUpdateCreate`. The resulting post, called a project update, has the fields `body`, `health`, `user`, `project` and `createdAt`. Earlier posts are listed with `projectUpdates(filter)`, and a single one is read with `projectUpdate(id)`. Anthropic's claude-tag-plugins repository describes this part of Linear's GraphQL API in its linear-api skill.

```graphql
projectUpdateCreate(input: {projectId, body, health})
```